**Questions and answers: logging session activity with the Zoom Video SDK on Windows**

*Where is there a full program to start from?*
The partner-built Zoom plugin in Anthropic's knowledge-work-plugins GitHub repository has one in its video-sdk skill for Windows. Titled "Session Join Pattern", it gives complete C++ code in `main.cpp` for initializing the SDK and joining a session. It also prints events as they arrive.

*Which SDK headers does it include?*
There are three: `zoom_video_sdk_api.h`, `zoom_video_sdk_interface.h` and `zoom_video_sdk_delegate_interface.h`. The file also declares `USING_ZOOM_VIDEO_SDK_NAMESPACE`.

*Is the JSON header required?*
No. The example marks `<json/json.h>` as optional, and its only job is parsing the config file.

*How does the program see who joined or left?*
Events arrive at a delegate, a class derived from `IZoomVideoSDKDelegate`. Its `onUserJoin` and `onUserLeave` methods are given an `IVideoSDKVector<IZoomVideoSDKUser*>*` list rather than a single user. The code loops up to `GetCount()` and fetches each user with `GetItem(i)`.

*How are video and mute changes read?*
`onUserVideoStatusChanged` and `onUserAudioStatusChanged` receive the same kind of list. For each user, `user->GetVideoPipe()->getVideoStatus().isOn` tells whether video is on, and `user->getAudioStatus().isMuted` tells whether audio is muted.

*What does chat handling look like?*
One callback reads both the sender's name and the message text:

```cpp
void onChatNewMessageNotify(IZoomVideoSDKChatHelper* helper,
                            IZoomVideoSDKChatMessage* msg) override {
    std::wcout << L"[CHAT] " << msg->getSendUser()->getUserName()
               << L": " << msg->getContent() << std::endl;
}
```

*Where do errors show up?*
They arrive through `onError(ZoomVideoSDKErrors errorCode, int detailErrorCode)`, and the example writes both codes to the console.